A member of a Claude Team or Enterprise organization who wants to send a deck to someone outside the company may find that "anyone with the link" sharing isn't available. On these plans, links to artifacts (the outputs created with Claude) are limited to the organization unless that default has been changed. The change has to come from an Owner or Primary Owner, who goes to Organization settings > Artifacts and switches on External sharing.